`cma-egress`, the egress gateway for self-hosted Claude Managed Agents, is installed on Kubernetes by first pushing an image built from `kubernetes/egress/Dockerfile`. Next, use OpenSSL 3.0 or later to create a P-384 certificate authority as `egress-ca.crt` and `egress-ca.key`, and store it with a random gateway key:

```bash
kubectl -n cma create secret tls cma-egress-ca --cert=egress-ca.crt --key=egress-ca.key
kubectl -n cma-server create configmap cma-egress-ca --from-file=ca.crt=egress-ca.crt
GATEWAY_KEY=$(openssl rand -hex 32)
printf %s "$GATEWAY_KEY" | kubectl -n cma create secret generic cma-egress-gateway-key --from-file=gateway-key=/dev/stdin
printf %s "$GATEWAY_KEY" | kubectl -n cma-server create secret generic cma-egress-gateway-key --from-file=gateway-key=/dev/stdin
unset GATEWAY_KEY
```